**Q: I've run plenty of evals, and two repetitions per variant seems too few to trust on any one task. Does the single-agent-loop-kit example run admit that?**

It does. The README in `examples/support-desk/example-run/` of `anthropics/single-agent-loop-kit` lists this among the things the run does not show, in the words "Two reps is thin." A rep is one repetition of the eval tasks for a variant, and the 2026-10-08 run used two per variant.

The reason it gives is arithmetic: with only two reps, a single flip in outcome moves a task's score by half. Its advice is to use three or more reps whenever a decision rests on a single task.